A clinic that has handled only housing cases begins taking on local shop owners as clients. The director wants to know which parts of the students' daily work will change once Claude knows about the new kind of matter.

She adds the practice area with `/legal-clinic:customize`, a skill in the legal-clinic plugin of Anthropic's anthropics/claude-for-legal repository. Before writing the change, Claude explains its downstream effects, and the skill names them. `/client-intake` will route matters of this type through the new template. `/draft`, `/memo` and `/client-letter` will use the practice-area prompts. `/research-start` will add the corresponding Westlaw search terms.

Small business is among the templates that the skill lists. If the profile has no jurisdiction rules configured when a practice area is turned on, the skill has Claude flag that tension.